**Q: Since `MessageParam` is a union in the Claude Java SDK v3, do I have to unwrap every message just to see its role and content?**

Only for some accessors. `role()` works on the union exactly as in v2. `content()` is there too and returns a `MessageContentParam`. In beta it returns an `Optional<BetaMessageContentParam>`, because a beta system message can have no content, so handle the empty case.

Unwrapping is required for `_role()`, `_content()`, and `_additionalProperties()`. In v3, the version for API version `2026-10-21`, these three live on the class for the role. Get that class with `asUser()`, `asAssistant()`, or `asSystem()`, then call the accessor on it:

```java
message.asAssistant()._content();
```